**Q: No grader or model is chosen yet for our Claude eval. What can the top of my custom page even say at this stage?**

Include what exists so far. The top of a custom eval or hillclimb page lists the flow, cases x reps (the number of cases and of repeated attempts per case), the grader and the model, limited to whichever are already known. Yours can omit grader and model for now.

Two items are available from the first build: the build time, and one plain sentence on what the page shows.

Once a score appears, state what it measures and which way is better, such as "Error rate per case, lower is better."